**Finding out what happens to API requests after they are sent**

An operations lead at a furniture retailer is writing an internal wiki entry about the company's product-description generator, which runs on a paid Anthropic API account. One heading is still empty: what becomes of the text after the tool sends it off? A colleague suggested filling the gap with "we ask for it to be removed whenever we like."

The colleague's line would be wrong, because Anthropic does not support ad hoc deletion (one-off removal on request) for paid API customers. The material for that heading is Anthropic's separate information on its data retention practices, which describes how data sent via the Anthropic API is kept. The Anthropic Privacy Center article "Can you delete data that I sent via API?" links to it. The lead should base the wiki entry on that retention information and state that on-demand deletion is not supported.